`is-this-a-problem`, a skill in the product-legal plugin of anthropics/claude-for-legal, sends two kinds of AI question to `/ai-governance-legal:use-case-triage`. For "Can we use [AI vendor / LLM] for this?", it notes that vendor AI terms may permit training on inputs and that the use case may need an AIA, an assessment to be confirmed before the feature ships; it asks "Is there an AI addendum? What data goes into the model?" For "Can we add AI to this feature?", it notes the use case may be missing from the registry and asks "What does the AI do — assistive or automated? Who does it act on?"